**How far did the delivery get? Locating a Claude API span export failure**

The Claude API exports OpenTelemetry spans by sending requests to a *destination*, a record of your observability platform's OTLP/HTTP endpoint and the credentials for it. A delivery has to find the host, connect to it securely, and get an answer. The error text suggests which of these stages broke. To read it, open the OpenTelemetry settings in the Claude Console and look at the **Delivery** column. A failed delivery turns the state to **Failing**, and hovering over that word reveals the last error. A destination marked **Disabled** gives its reason on hover too.

*Finding the host.* "Invalid address" suggests a hostname that doesn't exist, or one that doesn't resolve to a public IP address. "Temporary DNS failure" suggests that the lookup itself failed, for example because the hostname's DNS server returned an error.

*Reaching the host.* "Connection failure" means the API couldn't connect to the endpoint. "TLS failure" points to a TLS problem, and the endpoint's certificate is one possible source.

*Waiting for the host.* "Timeout" most likely means the endpoint was too slow to respond. It has 5 seconds to complete the TLS handshake and 5 seconds to send response headers, and the whole delivery is capped at 10 seconds.

*Hearing back.* An HTTP error with status 408, 429, or 5xx suggests an endpoint that was overloaded, was limiting the rate of requests, or had an error of its own. A 4xx status outside 401, 403, 404, 408, and 429 suggests a refusal of the request, for example over its size or format.

These are likely causes, so confirm each one against the endpoint before you change a setting.